**`client.beta.messages.create` with async tools**

`client.beta.messages.create` is the call to use when a beta feature, such as server-side `fallbacks`, runs alongside async tools on the Claude Messages API. The request also sends the beta header of that feature. Async tools, which let an application answer a slow tool call with `status: "running"` and finish it later, require neither the beta call nor a header on their own account.